# Questions and answers: status signals and feedback in Claude Code 2.1.295

**Can a terminal tell whether Claude Code needs attention?**
It can if it implements the Program Status Protocol, also called OSC 7501. Claude Code 2.1.295 added support for that protocol, which lets the terminal show three states: working, waiting on the user, and done.

**Can a mod alert the user directly?**
Yes. Mods are extensions that call `$` methods and render interface elements, and 2.1.295 gave them `$.ui.notify`. The notification is native, follows the notification setting that the user chose, and the method says which channel sent it. The same release let a mod's `Button` hold strings and `Text` as children, so one pressable list row can contain a chip or a dim detail.

**Why is a loop still running after Ctrl+C?**
At the idle prompt of an attached background session, 2.1.295 changed Ctrl+C so that it no longer touches a pending `/loop` wakeup. Pressing it twice detaches from the session while the loop goes on. Esc is the key that stops the loop.

**What does the new warning from plugin commands mean?**
It means that the settings file being written does not load. The warning comes from `claude plugin install`, `enable`, `disable` and `marketplace add`.

**Does a README without an install line fail validation?**
No. `claude plugin validate` prints the install line to paste, and the exit code stays the same, including under `--strict`.